After creating an agent for a property management firm, Tomás wants to confirm that deleting a saved note will ask for approval first. He has been tracking his settings in a spreadsheet.

The response to Create Agent (`POST /anthropic/v1/agents`) in the Claude Managed Agents beta on Amazon Bedrock already reports this. The memory toolset, `memory_toolset_20261030`, which lets an agent read and write memory stores, comes back in `tools` with a `configs` array holding the entries that the request sent, in order. Each entry has `type` and `name` (the same memory tool identifier), an `enabled` boolean and a `permission_policy`, which is an always-allow, always-ask or auto policy:

```json
{
  "type": "memory_delete",
  "name": "memory_delete",
  "enabled": true,
  "permission_policy": {"type": "always_ask"}
}
```

Beside `configs` sits `default_config`, the resolved default configuration for the toolset's tools. If Tomás had sent no entries, `configs` would be empty.